A hobbyist game developer started her Claude Code plugin with five helper programs in one folder. She now has twelve, covering building, testing and deploying, and she asks whether one folder is still the right call.

The plugin-structure skill in the plugin-dev plugin (anthropics/claude-plugins-official) ties the answer to count and categories. A flat `scripts/` directory, with every script side by side, is recommended for a simple plugin with 5-10 scripts that are all related. Categorized scripts, grouped by purpose, are recommended for 10+ scripts, clear categories or reusable utilities. Her original five fit the flat layout. Twelve scripts with obvious groupings point to the categorized one:

```
scripts/
├── build/
│   └── compile.sh
├── test/
│   └── run-unit.sh
├── deploy/
│   └── staging.sh
└── utils/
    └── log.sh
```